**Q: Is it true that math-olympiad gives Haiku more solvers than Opus? That seemed backwards until I thought about it.**

It's true. Anthropic's math-olympiad skill sets defaults per model tier, detailed in `references/model_tier_defaults.md`. Haiku uses 8 solvers and 3 verify passes, abstains after 2 revise fails and skips presentation. Sonnet uses 4 solvers and 5 verify passes, abstains after 3 revise fails and does the presentation pass. Opus uses 3 solvers and 5 verify passes plus a full pattern sweep, abstains after 4 revise fails and makes 2 presentation drafts, picking the cleaner one. The skill's principle is that weaker models get more parallel attempts and faster abstention, while stronger models get deeper verification and more presentation effort.